A ferry operator is setting up two jobs around its crew-roster plugin. A weekly report only needs to show which builds exist, and a release job has to publish new ones. The developer notices that both jobs call the same URL and wonders whether they need the same permission.

They do not. The Plugins API for Claude Enterprise organizations assigns a scope to each method on `/v1/organizations/plugins/{plugin_id}/versions`:

| Method | What it does | Scope |
| --- | --- | --- |
| `GET` | Lists the plugin's version history | `read:plugins` |
| `POST` | Uploads a new version and returns it | `write:plugins` |

Both calls use an Enterprise Admin API key. The report's key needs `read:plugins`, and the release job's key needs `write:plugins`. Because `POST` returns the new version, the release job gets its `id` directly from the response. The API is not available to Claude Platform (Claude Console) organizations or to organizations with HIPAA readiness enabled.